Suppose a user hands an MCP host the URI `skill://git-workflow/SKILL.md`. The scheme alone is not grounds for treating the resource as an Agent Skill. The host confirms the reference with `skills/get`, which yields the skill's entry if the server serves it and an error if not. References found in the server's `instructions` field or in another skill are confirmed the same way. Alternatively, an entry in `skills/list` settles the question, as that listing is the authoritative record of published skills. SEP-2640 (MCP Skills Extension, created 2026-04-23) applies this rule to every scheme and forbids hosts to infer skill status from the scheme.